**Q: Which classic analysis mistakes does `/validate-data` look for?**

The `/validate-data` skill in the data plugin of Anthropic's knowledge-work-plugins repository has a catalog of common data analysis pitfalls, and each of these seven is described with the problem and how to prevent it:

1. Join explosion, where a many-to-many join multiplies rows.
2. Survivorship bias, where only entities that exist today are analyzed.
3. Incomplete period comparison, where a partial period is set against a full one.
4. Denominator shifting, where the denominator changes between periods.
5. Average of averages, where pre-computed averages are averaged across groups of different sizes.
6. Timezone mismatches, where data sources use different timezones.
7. Selection bias in segmentation, where segments are defined by the outcome being measured.